`/clear` and `/context` are two Claude Code commands that Lydia Hallie recommends in her August 2026 article "Maximizing the value of your Claude Code sessions." Running `/clear` between tasks prevents prior, irrelevant context from being sent back to the model, which can reduce token usage. Running `/context` once in a fresh session shows what is loaded, such as `CLAUDE.md` and MCP tool definitions, so the user can cut anything unnecessary.